**Help desk ticket walkthrough: an access request for the Claude Console app**

**Report.** An engineer tried to open the Claude Console for Claude Models on Google Cloud (Anthropic managed) and landed on a Google page that read "Access blocked" with the code `access_not_configured`. The page offered a way to request access, and the engineer used it. Google's block page can also carry other codes, such as `admin_policy_enforced`, or a message from the administrator.

**Owner.** Removing the block falls to a Google Workspace or Cloud Identity administrator with the **Service Settings** privilege, who allows the app in the Google Admin console.

**Finding the app.** From **Security > Access and data control > API controls**, the route depends on the app's state:

- Someone has requested access, as in this ticket: click **Apps pending review**, point to the app and click **Configure access**.
- The app is already under **Configured apps**: click **Manage App Access**, point to the app and click **Change access**. No new app needs to be configured.

Both routes lead to the same two choices that a newly configured app gets.

**Scope.** This choice sets who is covered. The administrator wanted to cover the people with `roles/claude.admin`, so they clicked **Select org units**, then **Include organizations**, ticked each organizational unit those people are in and clicked **Select**. Leaving the top organizational unit selected would have covered everyone.

**Access to Google data.** The administrator chose **Specific Google data**, which lets the app request only the scopes that are specified. All three of these are needed:

- `openid`
- `email`, also written `https://www.googleapis.com/auth/userinfo.email`
- `https://www.googleapis.com/auth/claude.api`

The engineer was told that the change can take up to 24 hours to take effect.